**Can one MCP result ask for a user's form input and a model reply at the same time?**

*My server needs a GitHub username and also a sampled answer. Do those need separate trips under Model Context Protocol 2026-07-28?*

One `InputRequests` map, the set of server-initiated requests a client must fulfill, can hold both. Give each request its own server-assigned key:

```json
{
  "github_login": {
    "method": "elicitation/create",
    "params": {
      "mode": "form",
      "message": "Please provide your GitHub username",
      "requestedSchema": {
        "type": "object",
        "properties": { "name": { "type": "string" } },
        "required": ["name"]
      }
    }
  },
  "capital_of_france": {
    "method": "sampling/createMessage",
    "params": {
      "messages": [
        {
          "role": "user",
          "content": { "type": "text", "text": "What is the capital of France?" }
        }
      ],
      "maxTokens": 100
    }
  }
}
```

Here `github_login` is the elicitation request and `capital_of_france` is the sampling request. The server places the map in the `inputRequests` field of an `InputRequiredResult`.